**Q: If we publish a newer build tomorrow, does today's plugin version get overwritten? I want to compare the two afterward.**

Today's version is not overwritten. In the Claude Enterprise Plugins API, a plugin version is an immutable snapshot of the plugin's files from a single upload, so tomorrow's upload produces a separate version.

Comparison is straightforward because each version reports six fields about itself: `display_name`, `description`, `manifest_version`, `content_scan`, `components` and `reach`. They mirror the fields that the plugin object shows for its served version, meaning the one members receive. Reading the plugin describes only that served build, while reading each version describes that particular upload. To see whether a skill or command was added, fetch both versions and compare their `components` lists.